Files do not have to be mounted only when a Claude Managed Agents session is created; an uploaded file can also join a session that is already open. Doing so yields a session resource whose identifier starts with `sesrsc_`, as in `"sesrsc_01ABC..."`. A Ruby developer supplies the session ID, the type `"file"` and the uploaded file's ID. The Ruby SDK method for this later attachment is `client.beta.sessions.resources.add`.

```ruby
resource = client.beta.sessions.resources.add(session.id, type: "file", file_id: file.id)
```